Whether a team reaches Claude through Amazon Bedrock, Claude Models on Google Cloud (Anthropic managed), Claude Platform on AWS or the Claude API itself, it can define an agent once, keep versions of it and reuse it across sessions. Each of those four platforms provides this capability in beta and with all models, though on Amazon Bedrock parts of it behave differently. The capability is the agent configuration in Claude Managed Agents.